**The beta user profiles resource in Anthropic Ruby SDK 2.18.0**

The beta user profiles resource changed shape in Anthropic Ruby SDK 2.18.0, released 2026-12-07. It stopped sending a beta value by default, and its fields became those of the generally available resource plus `policy_attestations`. The enrollment URL method stayed. New in that release were eligibility list methods (list, retrieve and download), the fields `programs`, `enforcement_status` and `enforcement_actions`, and a filter on enforcement status when listing.